Editors at a publishing house notice that Claude's replies have shifted in style for everybody at once. Bartholomew, the managing editor, asks IT whether someone rewrote the company-wide guidance, and what it now says.

That guidance is the organization instructions, standing instructions for Claude that apply to every member. The Compliance API (`GET /v1/compliance/activities`) records changes in a `ClaudeOrganizationSettingsUpdated` activity as an `updates` entry of type `organization_instructions`. The entry shows only whether instructions were saved, never their text, so it can't answer his second question.

Each boolean is true when instructions were saved at that moment. Read `previous_value` first, then `current_value`:

- false then true: instructions were added
- true then true: their text was edited
- true then false: they were cleared

A script that ignores entries with equal values would miss every edit.